Comparing a Bundle's plugin list before and after a change in claude.ai shows the ID of whatever plugin was just added. In practice you read the list through the beta Claude Tag API for Claude Enterprise organizations, add the plugin in claude.ai to a Bundle meant to run it in Slack, then read once more. The ID that appears is valid for other Claude Tag Bundles too. This workaround is for plugins published by Anthropic, which the Plugins API leaves out of its listings.